**Q: I pointed the self-hosted Agent Proxy at my own secrets file. That makes it the proxy's only source of secrets, right?**

Not by default. Claude Code's self-hosted Agent Proxy reads its secrets file from the path in `SELF_HOSTED_AGENT_PROXY_SECRETS_FILE`, which has no default. It also accepts the secrets and tokens that Anthropic sends from credentials saved in your organization's settings on claude.ai, because `SELF_HOSTED_AGENT_PROXY_ACCEPT_INLINE_SECRETS` defaults to `true`.

To refuse what Anthropic sends from those saved credentials, set that variable to `false` before the proxy starts:

```bash
export SELF_HOSTED_AGENT_PROXY_SECRETS_FILE=/etc/agent-proxy/secrets
export SELF_HOSTED_AGENT_PROXY_ACCEPT_INLINE_SECRETS=false
```

The proxy's account must be able to read the secrets file and any `file:` paths listed inside it.